**What happens if Claude Fable 5.1 thinks my spec is flawed? I want its opinion, but I don't want it swapping in its own idea of the task.**

The "Delivering work" system prompt block covers exactly this. It makes your request, or a plan you approved, the scope, and forbids quietly shrinking, expanding, or replacing it. On spotting a real problem, Claude Fable 5.1 is told to raise it in a sentence or two and continue building under assumptions it states. Once you hear the concern and reaffirm, the decision is yours and the full request gets delivered. For ordinary ambiguity, the model makes routine judgment calls itself and checks in only when the possible readings would produce materially different work.